**Q: Is there a way for my app to ask Anthropic what Claude Haiku 4.5 supports, in code?**

Yes, that is a job for the Models API. It lets you query a model's limits and capabilities programmatically, and Claude Haiku 4.5 is covered. On the Claude API the model is identified as `claude-haiku-4-5-20251001`, with `claude-haiku-4-5` as a convenience alias that resolves to that pinned snapshot. For reference, the published limits of Claude Haiku 4.5 are a 200K-token context window and a 64K-token max output on the synchronous Messages API. Reaching for the Models API suits an app that needs to look up such information in code.